**Troubleshooting: a long conversation with Claude has lost an earlier detail**

**Symptom.** Late in a long chat, Claude no longer reflects something that was settled near the start. The user has typed far less than a novel and doubts that any limit could have been reached.

**Background.** A language model's context has a maximum size, called the context window. Flagship Claude models could hold up to a million tokens when the Claude Academy tutorial on context was written, roughly three copies of Moby-Dick. The user's typing is only part of what fills that space. A lot of material, known as prepended context, is added before Claude sees the user's first token, and its exact contents vary from product to product.

**Possible cause.** The conversation may have been compacted. Compaction happens when the window nears its limit, and it lets the conversation continue instead of forcing a new one. It runs in this order:

1. The app notices the limit approaching. It holds back the user's next turn rather than sending a request that might overload the window.
2. Claude receives the conversation so far, with a prompt asking for a summary of everything that has happened.
3. The summary takes the place of the conversation history, and the held-back query goes to Claude for a response.

After step 3, Claude is working from the summary rather than from the original messages. Compaction is a summarization technique, so it may drop details.

**Fix.** State the missing detail again in the next message. That places it back in the current context, where Claude can use it in its reply.